**How long can Claude Code keep working on its own?**

Anthropic gives no fixed duration. The FAQ in its article on agentic coding says the length depends on your task complexity and project requirements. In general terms, Anthropic says agentic coding tools like Claude Code can work for extended periods, maintaining context and building on previous work. The concrete example it cites is Rakuten's seven-hour autonomous refactoring session, which Anthropic presents as a demonstration of sustained technical work without human intervention.